**Troubleshooting: `403 user_profile_not_billable` for a customer who shows as Linked**

**Symptom.** Your back end calls Claude as its operator service account, names a customer's user profile, and sets `bill_to: "user_profile"` in `billing_policy`. The response is `403 user_profile_not_billable`, yet the customer appears as **Linked**.

**A cause to check.** That request style is operator-only authentication, the default in Linked billing (part of the Claude Platform OAuth beta). It needs no customer access token and keeps working when the token has expired. It stops being accepted when `disable_operator_only_auth` is on. With that setting, the service account alone gets this 403 for a linked customer, while it can still manage user profiles and send the requests that you pay for.

**Fix one: send the customer's token.** The setting exists so that only a customer's own OAuth access token bills them, which stops a wrong user profile from charging the wrong customer. Move the failing code path to the customer's access token.

**Fix two: restore the default.** On the app's **Client authentication** tab in the Claude Console, turn off **Disable operator-only tokenless authentication** under the operator service account.

**Related failures while the setting is on.** Billing depends on refreshes. If one customer's refresh token is lost, that customer can't be billed until they link again. If failures spread across all customers as tokens expire, look for something that stopped refreshes, such as **Offline access** being turned off or the default workspace being cleared.